**Authenticating an agent update on Google Cloud**

No Anthropic API key appears when Update Agent modifies a Managed Agents agent (beta) through Google Cloud (Anthropic managed). The `Authorization: Bearer` header is still present, as it is for `api.anthropic.com`, but its value is a Google application-default access token:

```bash
-H "Authorization: Bearer $(gcloud auth application-default print-access-token)"
```

The shell obtains the token by running `gcloud auth application-default print-access-token`.